Someone who receives a promotional message that claims to come from Anthropic can begin by looking at the sender's address. An address with any ending other than the company's two official ones does not match how Anthropic sends its marketing, because all of its marketing emails come from addresses with one of those endings. The two endings to look for are anthropic.com and claude.com.